After upgrading from the Free plan, a Claude for Outlook user has to sign in again from the Claude pane, and the state of the sign-in code determines the button. A code that is still on screen goes with "Continue in browser", labeled "Continue in a new window" in new Outlook on Windows. An expired code goes with "Start over". The remaining way to sign in again is "Log in".